`allowed_domains` and `blocked_domains` are optional parameters of the web fetch tool in the Claude API. The first lists the only domains Claude may fetch from, and the second lists domains it must never fetch from. One tool definition cannot combine them, so choose a single approach. This entry confines fetching to two domains:

```json
{
  "type": "web_fetch_20250910",
  "name": "web_fetch",
  "allowed_domains": ["example.com", "docs.example.com"]
}
```